The `breaking-change` label in the anthropics/claude-code-action repository marks a pull request that could disturb existing users of Claude Code Action. The contributing guide says to add it if a workflow that works today could fail or behave differently after upgrading, with no change on the workflow's side. Its stated reason is that workflows on `@v1` get each release straight away, "so this is their only warning."